**Q: I'm a trademark lawyer, not a developer. Am I right that setting up the ip-legal plugin won't have me editing config files?**

Yes. The cold-start-interview skill, which handles setup for the ip-legal plugin in Anthropic's anthropics/claude-for-legal repository, says the lawyer should never see a YAML config file. What you should see is a document about your own practice that you can edit in plain English. The skill also describes the experience it is aiming for: you should leave the conversation feeling that you have just onboarded a sharp new paralegal who asked exactly the right questions.